Custom artifacts are the option in Claude for work that none of the named kinds of artifacts covers. Claude has named kinds for common jobs like documents, presentations and designs. When the need is something else, such as an interactive tool or an intake form, a custom artifact, meaning an interactive page built for that request, is the thing to ask for. The request can state which kind of artifact is wanted, or it can simply describe the work so that Claude picks what fits the task.